**For Claude Linked billing, is `code_challenge` just my verifier string sent again? Python, standard library only if possible.**

They're different values. The PKCE code verifier is a random secret that stays on your back end until the code exchange. The challenge is its SHA-256 digest, encoded as URL-safe base64 with the trailing `=` padding removed. The standard library handles it all:

```python
import base64
import hashlib
import secrets

state = secrets.token_urlsafe(32)
code_verifier = secrets.token_urlsafe(64)
digest = hashlib.sha256(code_verifier.encode()).digest()
code_challenge = base64.urlsafe_b64encode(digest).rstrip(b"=").decode()
```

In the pushed authorization request that starts a Linked billing approval (Claude Platform OAuth beta), send `state` and `code_challenge`, with `code_challenge_method` set to `S256`. Save `state` and `code_verifier` on your back end, tied to the browser session and the customer's record.